**Planning meeting minutes: retuning a Claude-powered support assistant for a newer model**

*Illustrative minutes.*

**Item 1: Method.** The group agreed to retune the prompts by hill-climbing, which means running a fixed eval, studying failures, making a change and rerunning. This suits a move to a newer Claude model. Proposals for each round must take the new model's breaking changes and behavioral shifts into account.

**Item 2: Readiness per flow.** The ticket-routing flow has no eval. Iterating without one is editing and hoping, so `/claude-api hillclimb` will not start for that flow yet. The owner will run `/claude-api build-eval` first and return with both an eval script and a baseline number.

The reply-drafting flow has a script written in-house, outside `build-eval`. It has therefore never had the eval audit of its cases, runner and grader. One member proposed running only the hillclimb flow's Step 0.5 checks. The proposal was rejected, because those checks are the must-pass subset of the audit and not the whole list. The full audit will be done before any round.

**Item 3: Metric.** The outcome the group wants is replies that resolve the customer's problem. The existing script checks whether a reply links a help article, a behavior merely assumed to track resolution. The full resolution eval is too expensive to run every round, so the link check is accepted as a behavioral proxy on two conditions. The plan states up front that it is a proxy, and the winning version is run once on the real resolution eval at the end.